**Q: flow.json in Clinical Trial Forecast: what's the format?**

`flow.json` is the simulation architecture, written as an ordered list of stages in the shape `{"stages": [...]}`. The skill's `sim_finalize.md` prompt (anthropics/life-sciences) says there are typically 8-14 stages. Each stage has an `id`, a `label` of at most 4 words, a `sublabel` of at most 10 words, and a `category` chosen from "input", "transform", "trial", "analysis" or "output". A `description` of 2-4 plain-language sentences says what is drawn or computed and why. `math_detail` gives the exact equations or sampling rule in LaTeX-style text, plus 1-3 bullet notes on choices. `params_used` lists parameter ids, and `code_ref` names the function or functions in `simulate.py`.